Amara writes a newsletter that compares personal AI assistants, and a reader has asked whether anyone outside the maker has examined one of them for security holes.

For Claude Duet, Anthropic's agent that works across a user's accounts, Anthropic says an external penetration-testing firm tested the product, and that the firm had access to Anthropic's source code.

A follow-on engagement covers two specific parts: the cloud browser that the agent drives, and the sign-in form in the Claude app where users type passwords. Anthropic described it as "running now" in "Claude Duet safety, privacy, and security", published October 23, 2026 and updated December 10, 2026. Amara can report the first test as having taken place and the second as in progress at the time of that post.